**`claude --effort low` and `claude --effort max`**

The `--effort` flag takes a level name when Claude Code launches and sets the effort level, meaning how many resources the model spends, for that session only. The effort comparison exercise uses it for the two extreme runs, each in a new folder:

```bash
# from an empty folder outside any repo
# low run
mkdir effort-low && cd effort-low && claude --effort low
# max run
cd .. && mkdir effort-max && cd effort-max && claude --effort max
```

On Enterprise plans an admin can cap effort per model. If you request a level above the cap, Claude Code runs at the cap and tells you so.